A museum's digital producer runs curator talks in a video panel on the exhibition page. The page already displays the talk's title and presenter, so he wants the call's own details removed for a cleaner look.

Component View of the Zoom Meeting SDK, which embeds a meeting in a page element, controls this through `customize.meetingInfo`, an array of the meeting details to show. The Embed Meetings guide in the Zoom plugin (part of Anthropic's knowledge-work-plugins repository) uses this list in its setup example:

```javascript
meetingInfo: ['topic', 'host', 'mn', 'pwd', 'telPwd', 'invite', 'participant', 'dc', 'enctype']
```

An empty array lists nothing to show, and the guide uses it to hide the meeting info. The producer passes it when initializing the client:

```javascript
await client.init({
  zoomAppRoot: document.getElementById('meetingSDKElement'),
  customize: {
    meetingInfo: []
  }
});
```